Porting an application from the Claude API to an AWS offering raises the question of which models can still change effort mid-conversation. One AWS offering keeps eight of the Claude API's ten and drops just the Mythos pair, Claude Mythos 5.1 and Claude Mythos 5.2. What remains is Claude Haiku 5.5, Sonnet 5.5 and 5.6, Opus 5, 5.5 and 5.6, and Fable 5.1 and 5.2. That offering is Claude Platform on AWS, where per-message effort is in beta for the Messages API.